A scheduling assistant's developer keeps adjusting a script that links a Claude workspace to an activated Google Cloud Storage bucket, yet the Admin API still refuses it. The IDs are correct.

Two attach errors in Enterprise Frontier Safeguards (EFS, beta) customer-owned storage come from the organization's situation, so read `error.details.error_code` before touching the script again.

`baa_confirmation_required` appears when the organization has a Business Associate Agreement (BAA). The remedy is to turn on EFS in the Claude Console and select the checkbox about protected health information.

`workspace_policy_violation` means the organization's policy refuses the request, for example because the policy requires Anthropic Human Review. The policy has to be changed first.

Unless the `message` lists changes that were saved, a request that fails with either code has changed nothing.